For Patent Local Rule (PLR) 3-3 invalidity contentions, petition exhibits in inter partes or post-grant review (IPR/PGR), or §102/§103 defenses, claim elements are compared with prior art, and the flag is `--invalidity`. When the deliverable is PLR 3-1 infringement contentions, IPR/PGR response exhibits or complaint exhibits, the comparison is with the accused product, and the flag is `--infringement`. Auditing someone else's chart uses `--review`. These flags are the three patent sub-modes of `/claim-chart`, a skill in Anthropic's claude-for-legal repository.